"Join (attendee)" is the flow in the Zoom plugin's macOS Join/Start Pattern that brings a Zoom Meeting SDK app into a meeting as an attendee. It has four ordered steps. First, the app gets a short-lived signature from the backend. Second, it initializes and authenticates the SDK and verifies the callback result. Third, it joins with the meeting number and passcode. Fourth, it registers the required meeting delegates before user interaction. The Zoom plugin is part of Anthropic's knowledge-work-plugins repository on GitHub.